**Date range rules of the Usage and Cost Analytics API**

The Usage and Cost Analytics API (beta) restricts date ranges that Claude's legacy Usage and Cost API left open, since the legacy API accepts any range. `starting_at` must fall on or after January 1, 2026, and within the last 456 days. One request spans at most 31 days, or 24 hours when buckets are `1m`. `ending_at` becomes mandatory whenever `time_bucket_width` is set. Cover a longer period by splitting it across several requests.